After months of use, the notes that Jonah's research assistant agent keeps have become a jumble. Every few weeks he reads old conversations next to those notes and rewrites them by hand, which takes up an afternoon.

The Claude API's Dreams API covers this chore. A dream, represented as a `BetaDream` object, is an asynchronous job that reads a memory store and past sessions, then writes a reorganized version of that memory store. Those are the same two things Jonah consults by hand. Because the job is asynchronous, it carries a `status` such as `pending`, `running`, `completed`, `failed` or `canceled`. By default the result goes to a new memory store and the input store isn't changed. The Dreams API is in research preview, so its request and response shapes may change.